Rosalind bought her first house in the autumn, and the list of jobs taped to her fridge keeps growing. She already uses Claude to think the jobs through, and she wonders whether it can also help her find someone nearby to do the work.

The Claude marketplace lists a plugin for this purpose. It is called Thumbtack, and its tagline is "Find and hire local pros in Claude". A plugin is an add-on, and this one integrates Thumbtack into Claude so that users can take action on their home projects. For Rosalind, that means finding and hiring a local professional, or "pro", for the jobs on her list. To get it, she opens the Thumbtack listing in the Claude marketplace and selects "Add to Claude", a link that opens in a new tab.